# How to uninstall a retired plugin from your users' machines in Claude Code

A Claude Code plugin marketplace is a catalog file, `marketplace.json`, whose `plugins` array lists what users can install. Deleting an entry can leave a copy of the plugin behind on machines that already have it. To have Claude Code uninstall that copy, add `"forceRemoveDeletedPlugins": true` at the top level of the file, next to `name` and `plugins`:

```json
{
  "name": "your-marketplace",
  "owner": { "name": "Your Org" },
  "forceRemoveDeletedPlugins": true,
  "plugins": [
    { "name": "code-formatter", "source": "./plugins/code-formatter" }
  ]
}
```

Push the change. After a user's copy of the marketplace has picked it up, Claude Code takes three steps when it starts a session on that machine.

1. **It finds what is gone.** Claude Code checks the plugins the user installed from your marketplace against the current entries and against the `renames` map, which records former plugin names. A plugin that is neither listed nor renamed counts as removed.
2. **It uninstalls.** Newly removed plugins are uninstalled at user scope. At project and local scope, the uninstall covers only the folder the session started in. A plugin installed only through managed settings is left in place.
3. **It tells the user.** Every uninstalled plugin appears under **Needs attention** on the **Installed** tab in `/plugin`.

One group of users is exempt on Claude Code v2.1.348 or later. If a user's `github` or `git` marketplace source has a `path` field set to anything other than `.claude-plugin/marketplace.json`, removed plugins stay installed for that user even with the setting on.